**Q: `latency_s` is `0.0` for every case in my Claude app eval. Fast responses getting rounded down, maybe?**

Treat it as a bug in the runner, the script that sends each input through your app and records the metrics. A zero in a column that should never be zero isn't a result. There are three typical causes to look for:

1. A field-name mismatch, where the code reads a different name from the one that was written.
2. A silent lookup failure, where a search found nothing and raised no error.
3. A default value that papered over an exception, so the zero got recorded in place of the failure.

The same reasoning applies to a `cost_usd` of `$0.00`. Fix the runner before reporting the numbers.